**How do I set up Claude for Small Business?**

Anthropic gives three steps. First, toggle Claude for Small Business on in Claude Cowork. Second, connect your tools. The package's connectors, which link Claude to other software, cover Intuit QuickBooks, PayPal, HubSpot, Canva, Docusign, Google Workspace, and Microsoft 365. Third, pick the job you want done, for example planning payroll or chasing invoices. The jobs come as ready-to-run workflows that are included in the package. Once a job is under way, you approve before anything sends, posts, or pays.